**Glossary: terms for replaying thinking blocks across Claude models**

These entries cover preserved thinking on the Claude API, where a client sends `thinking` blocks from earlier turns back in later requests.

**Signature.** The `signature` field of a `thinking` block. It records the model that produced the block, the previous thinking block, and the conversation record.

**Conversation record.** The part of the signature that stands for the conversation leading up to the block. The request's `model` field lies outside it, so sending the next turn to a different model leaves the record as it was.

**Model check.** The first question the API asks of a replayed block: does the model now reading it read blocks from the model that produced it? The answer is yes for the producing model itself and for a fixed set of other models.

**Prefix check.** The second question, asked only once the model check is done: is the conversation before the block unchanged? The two checks share one response.

**Edit.** A change to the conversation that precedes a replayed block, which is what the prefix check looks for. A new value in `model` is not an edit, and for that reason a model switch taken alone never fails the prefix check.

**`prefix_mismatch_behavior`.** The setting tied to the prefix check, with two modes: `"error"` and `"drop_block"`. The behavior of model switches was observed on the Claude API under both modes, using `claude-opus-5`, `claude-opus-5-5`, `claude-fable-5` and `claude-fable-5-1`.

**Model switch.** Any turn whose `model` differs from that of an earlier turn in the same conversation. It is the event that the model check exists to handle, while the prefix check concerns the content before the block.